For up to an hour after an Owner disables it, a tab left open on a Claude artifact may still show who else is viewing, whereas any newly loaded page stops showing that immediately. This timing describes turning off Artifact presence, the setting in Organization settings > Artifacts for Team and Enterprise organizations.